A mail provider's instructions may suggest port 465, but copying that number into a self-hosted Claude Managed Agents configuration stops the server from starting. STARTTLS is the only way this server connects to an SMTP server. The setting involved is `mail.port`, also available as `CMA_MAIL__PORT`. Removing it returns the server to the default port, `587`, which the server must be able to reach directly unless you set a different port.